A newsroom copy-editing bot loads a long house style guide as its standing instructions. The developer counts only tokens from the editors' messages and is puzzled that Claude Haiku 5.5 conversations get summarized well before that count reaches the configured limit.

With compaction at a token threshold on the Messages API, which replaces older turns with a summary, the trigger is compared against the whole prompt. That total includes the system prompt, tokens read from the prompt cache, and tokens written to it, so caching the style guide does not take it out of the count.

Anthropic showed that the system prompt counts with three extra sessions on Claude Haiku 5.5 that paired a 22,000-token system prompt with a 50,000-token trigger. When picking a trigger, the developer should add the style guide's size to the amount of conversation to be held before a summary.